`inference_headers` is a key in the Claude Office add-in manifest, the XML file generated by the `/claude-for-msft-365-install:manifest` command of the claude-for-msft-365-install plugin. Its value is a JSON object of extra HTTP headers, and the add-in attaches them to every request it sends to the LLM gateway configured at `gateway_url`. The intended use is accounting or cost-allocation tags, which removes the need for a header-injecting proxy. The key has an effect only when a gateway is in use, and direct cloud connections ignore it.

```bash
inference_headers='{"x-application-id":"app123"}'
```